"Only people in its SCIM directory" is an identity provider option in a Claude parent organization that limits sign-in to people the provider's directory lists as active. Parent organization owners and the primary owner of each organization under the parent can also sign in, so owners can't lock themselves out. Parent organization admins get no such exemption. The option needs directory sync set up for that identity provider. It's part of split domains, in beta for parent organizations enrolled in centralized management, on Enterprise plans and Claude Platform.